**Don't resumed sessions start their cost at zero?**

*I wrote my cost accounting a while back on the understanding that a resumed session starts from $0, both in the Claude Agent SDK and with `claude -p`. Is that still true?*

That was true before Claude Code v2.1.277. On those versions, a session resumed through the SDK or `claude -p` started its totals at zero, so each call's results covered only that call and left out what the session had spent earlier.

From v2.1.277, Claude Code saves the session's totals to its transcript on a normal process exit and restores them when a later call resumes or forks the session. Code that sums `total_cost_usd` across resumed calls now double-counts, so read the latest result for the session total. The figure is a client-side estimate on any version.